**Alt+T thinking toggle and faster @ mentions**

Alt+T became the thinking toggle in Claude Code 2.0.72, released December 17, 2025. The toggle had been on Tab, and it was moved to avoid accidental triggers. The same version sped up the file suggestions shown for an @ mention, making them about 3× faster in git repositories.